`onSmartSummaryEnableRequestReceived` is the callback that the host or cohost receives in the Zoom Meeting SDK for Windows when another user asks to enable Smart Summary, Zoom's AI-generated meeting summary feature. It passes an `IMeetingApproveEnableSmartSummaryHandler*`. On that handler, `GetSenderUserID()` returns the requester's ID and `ContinueApprove()` approves the request. The Zoom plugin in Anthropic's knowledge-work-plugins repository implements it as follows:

```cpp
void onSmartSummaryEnableRequestReceived(
    IMeetingApproveEnableSmartSummaryHandler* handler) override 
{
    if (handler) {
        unsigned int requesterId = handler->GetSenderUserID();
        // Approve or handle the request
        handler->ContinueApprove();
    }
}
```